**Q: Env vars for the Zoom plugin's chatbot example: which ones?**

Six are defined in the `.env` file of the chatbot setup guide in the partner-built Zoom plugin for Claude (anthropics/knowledge-work-plugins):

```bash
# .env
ZOOM_CLIENT_ID=your_client_id_here
ZOOM_CLIENT_SECRET=your_client_secret_here
ZOOM_BOT_JID=v1abc123xyz@xmpp.zoom.us
ZOOM_VERIFICATION_TOKEN=your_webhook_secret_token
ZOOM_ACCOUNT_ID=your_account_id

PORT=4000
```

`ZOOM_CLIENT_ID` and `ZOOM_CLIENT_SECRET` are used to request an access token. `ZOOM_BOT_JID` is the bot's JID, its chat identifier, written as an address at xmpp.zoom.us. Despite its name, `ZOOM_VERIFICATION_TOKEN` holds the webhook secret token, which the example uses to check webhook signatures. `ZOOM_ACCOUNT_ID` holds your account ID, and `PORT` is set to 4000.